A green "Connected" badge lights up in a wedding-photography booking app as soon as the assistant's session starts. One studio owner complains that the badge is green while the assistant cannot reach her task board at all.

The badge is reading the wrong signal. In Claude Managed Agents, the task board is a declared MCP (Model Context Protocol) server, and its login comes from a vault, the credential store attached through `vault_ids`. If that credential is invalid, session creation still succeeds. The failure shows up separately, as a `session.error` event that describes the MCP auth failure.

The app should watch the session's events and switch the badge to a warning when such a `session.error` arrives, treating successful creation only as proof that a session exists. Authentication is tried again on the next `session.status_idle` to `session.status_running` transition.